**Stopping command-based plugin sources without breaking the company marketplace**

Henrik reviews developer tooling for a manufacturer. He wants Claude Code to refuse plugin sources of the command type, but the company's own marketplace relies on a header helper command, and he doesn't want to break it.

The key `disableCommandPluginSources` handles this case:

```json
{
  "disableCommandPluginSources": true
}
```

When `true`, it blocks `command` plugin sources. It also blocks marketplace `headersHelper` commands, except for a marketplace that managed settings themselves declare. Henrik should therefore declare the company marketplace in managed settings, the policy the organization deploys. If he leaves the key unset, it follows `allowManagedHooksOnly`.

The key requires Claude Code v2.1.229 or later, and the `headersHelper` block requires v2.1.238 or later. It is managed-only, so putting it in a user or project settings file has no effect.